Unless an automated safety system flags it, content that Anthropic retains from Claude use cannot be reached by a human reviewer. Those systems check for potential harm and nothing else. A flag for potential serious harm sends the content to a small group of designated safeguards staff, who are bound by contract to confidentiality, scoped to what they need to know, and subject to two-person approval for regulated data categories. Anthropic calls this process human review and treats it as a very narrow exception.